**Files API storage in self-hosted Claude Managed Agents**

The Files API, when you turn it on in self-hosted Claude Managed Agents, splits what it stores about a file between two places. The file's contents go to your file store, which is either a bucket or a directory. The file's name, size, and owner go to the server's database. Both locations belong to your deployment.